Newly in charge of a Model Context Protocol (MCP) interest group, Ravi has been improvising: calls happen when someone remembers, and notes stay in his personal notebook. He wants a checklist of what the job requires.

Every MCP Lead (in a working group) and Facilitator (in an interest group) must:

- schedule and run regular meetings
- set agendas with participants and publish them in advance
- make sure meeting notes are published
- keep the charter and other group documentation current
- keep the member list and access list current in the access repository, github.com/modelcontextprotocol/access
- recruit and retain a broad membership across organizations and perspectives

As a Facilitator, Ravi should put the calls on a regular schedule, post each agenda beforehand, and see that the notes get published.